**Old Claude Opus 4.5 agent here, with forced status messages so users see activity. Keep them on Claude Opus 5.6?**

Replace them with progress updates. That swap is on the Claude Opus 5.6 migration checklist for Messages API code written for Claude Opus 4.6, Claude Opus 4.5 or Claude Opus 4.1.

If removing the forced messages means editing `system` or `tools`, apply the edit in new conversations; in a running conversation you might need to drop the failing blocks. Two neighboring items also apply from Claude Opus 4.5. Replace forced tool use with `auto`, and ask for summaries with `display` if your interface shows thinking or the text between tool calls.